Time spent on trade show prep fell by 40% after one Anthropic marketing group built self-serve event enablement for the Sales team. Anthropic reported the reduction on January 26, 2026, in an article from its "How Anthropic uses Claude" series that surveyed results from marketers building with Claude. The group that built the enablement was Partner Marketing.